`prompt-audit` is a command of the Claude API skill, which ships with Claude Code. It reads a project's prompts together with its request code, then reports what was written for a different model. Run it inside Claude Code:

```text
/claude-api prompt-audit
```

The whole audit is this single command.